**Fast mode on Claude Fable 5.2 works without a beta header**

Fast mode, requested with `speed: "fast"`, is supported for Claude Fable 5.2 in Messages API requests on the Claude API with no `fast-mode-2026-02-01` header. Sending the header anyway is harmless, and such requests continue to work. During a migration, retain `speed: "fast"` only when the destination model has fast mode available. Retaining it calls for a new cost baseline against fast mode prices, which for Claude Fable 5.2 are $16 USD per million input tokens and $80 USD per million output tokens.